The `type` field of a value in `policy_attestations`, the beta parameter that Anthropic-approved platforms send to the Claude API's `POST /v1/user_profiles`, is either `list` or `policy`. `list` says the platform found the end customer in a version of the attestation key's eligibility list, and `eligibility_list_id` (prefixed `elst_`) names that version. `policy` says the platform itself applied the definition in the key's policy. Only platforms Anthropic has approved to apply the definition themselves may use `policy`; others use `list`.

```json
{ "type": "list", "eligibility_list_id": "elst_..." }
```